# Tutorial: an async Python client behind a proxy that cannot change

Suppose an `AsyncAnthropic` client from the `anthropic` Python package 2.0.0 (Claude API version `2026-10-21`) talks to the Claude API through a proxy that only understands `X-Api-Key`. The SDK now puts the key in `Authorization: Bearer <key>`, so the key has to be returned to the old header.

**Step 1: pick the technique for your language.** Python, PHP and Ruby move the key out of `Authorization` on its way out, Python with an `auth` function on the HTTP client and the other two with a middleware. TypeScript (`defaultHeaders`), C# (`ExtraHeaders`), Go (`option.WithHeader`) and Java (`putHeader`) set `X-Api-Key` by hand.

**Step 2: write the function and attach it.**

```python
import httpx2
from anthropic import AsyncAnthropic, DefaultAsyncHttpxClient


def send_x_api_key(request: httpx2.Request) -> httpx2.Request:
    if request.headers.get("Authorization") == f"Bearer {api_key}":
        del request.headers["Authorization"]
        request.headers["X-Api-Key"] = api_key
    return request


client = AsyncAnthropic(
    api_key=api_key,
    http_client=DefaultAsyncHttpxClient(auth=send_x_api_key),
)
```

The function is called for every request the client sends, and retries go through it too. The synchronous `Anthropic` client takes the identical function through `DefaultHttpxClient(auth=send_x_api_key)`.

**Step 3: check the other Python clients in the project.** `AnthropicAWS` is affected by the header change: both its `api_key` argument and `ANTHROPIC_AWS_API_KEY` now go out as a bearer token, as they do for the AWS clients in TypeScript, Go, PHP and Ruby, and for C# in the `Anthropic.Aws` release that depends on v13. `AnthropicFoundry` needs nothing, because it still sends `x-api-key`; the Foundry clients of the TypeScript, C#, Go, Java, PHP and Ruby SDKs also send their key in that header.